**Response fields for monitoring Claude Platform telemetry destinations**

*I'm building an internal status board and want a row for each OpenTelemetry destination we have on Claude Platform. What can I read from the API to fill those rows?*

Two response fields suit that board: `state` and `delivery_health`. Both appear in responses from the Claude Platform telemetry destinations API, which manages the destinations used by OpenTelemetry API tracing. The API has a list request, alongside create, update, delete and test, so listing is the natural starting point for one row per destination. The response fields, `state` and `delivery_health` among them, are described in the reference under the beta organization endpoints, at `https://platform.claude.com/docs/en/api/beta/organization/telemetry_destinations.md`. Check the field definitions there before you write your parsing code.